**Why Code sessions break after copying to a different user account**

Code sessions, scheduled tasks, plugins, and project folders stop working when copied data lands under a different OS user name or home-directory path. Keeping both unchanged is one of the conditions for copying Claude Desktop on third-party (3P) data between devices. An administrator also confirms that the platform (macOS, Windows, or Linux) and CPU architecture are unchanged and that the app version is equal or newer. Credential dependencies of the configuration, for example an AWS named profile, a Google Cloud credentials file, or a credential helper or other helper script, are recreated as on the old device.